**The timings show the slow phase. Why read the workflow first?**

*My Claude Managed Agents dynamic workflow run was slow, and the event timestamps make the bottleneck obvious. The fix is in my client code anyway. Can't I just make the change?*

Read the workflow that run used first. In Claude Managed Agents (beta), timings tell you when each phase and thread ran, but they don't reveal what the workflow made them wait for. That holds when the cause looks obvious and when the edit is in your own code, for quality and cost work as well as speed.

Begin with what needs no paid turn: `workflow_run.created`, each thread's first input, and the `system` of workflow-defined agents. Then ask the agent to print the workflow, a paid turn, before editing the agent or the client.